Someone replying to an email thread through an MCP tool might be shown a Recipients field already containing `alice@company.com, bob@company.com`. That person can see the suggested addresses and change them before submitting the form. The starting text comes from a `default` value in the server's elicitation request, the Model Context Protocol's way of asking for input on demand, and it is pre-populated by clients that support defaults. SEP-1034 (created 2025-07-22, status Final) called this property "User Visibility". Requirements changed after that proposal was finalized are recorded in the current MCP specification.